**Companies and people compared: lookups in List Mode**

When a seller hands over a list to qualify, the Common Room plugin's prospect skill (in its List Mode) treats company rows and person rows differently. Both begin with the same tool, `commonroom_list_objects`, which shows whether a row is already in Common Room. Anything found there retains its existing owner, segments, scores and signals. Only the new rows go on to Prospector, Common Room's data for net-new prospects.

| | Companies | People |
|---|---|---|
| Check for a known record | By domain | By email |
| Prospector object | `ProspectorCompany` | `ProspectorContact` |
| Prospector search key | `groupWebsite` `eq` the domain | `fullName` and `companyDomain`, when the row has both |
| Caution | `like` brings back unrelated companies, so the match is exact | An email or LinkedIn URL alone cannot be searched |

For companies, the skill spells out the query. Claude asks for `primaryWebsite` along with `description`, `employees`, `revenueRange`, `subIndustry`, `technologies` and `location`. As many as 25 domains fit in a single query when they are combined as `eq` clauses inside an `or` group, and `primaryWebsite` is the field that ties each result to its original row.

For people, the constraint is the input. A new person whose row offers only an email or only a LinkedIn URL gets the label "not looked up", because Prospector offers no search on those values alone. A row that was searched without a match is a different case: it stays in the list and is labeled as not found.